**Q: I'm building a chatbot for Zoom Team Chat with Claude's help. Is there any written guidance on the webhook side, or do I have to piece it together myself?**

A: There is a dedicated guide. The Zoom plugin, a partner-built Claude plugin kept under `partner-built/zoom-plugin` in the GitHub repository anthropics/knowledge-work-plugins, includes a document titled "Webhook Architecture" in its team-chat skill, at `skills/team-chat/concepts/webhooks.md`. It describes itself as a "Complete guide to understanding and implementing Zoom Team Chat webhooks for interactive chatbots." It explains how Zoom calls your server, the one-time endpoint setup, the main event types, the headers and body of each request, signature verification, a basic handler pattern in Node.js, and handlers for individual events such as URL validation.